The CLAUDE.md file of the Sentry autofix quickstart (anthropics/claude-quickstarts) gives Claude Code an opening routine for setting up or debugging the project. Claude Code is to invoke `/claude-api` first, which loads the Managed Agents API reference, and to treat it as the source of truth for SDK calls instead of guessing field names. Next it uses the Sentry plugin, installed by `./start.sh`, to list the organizations and projects the user can access, and the user chooses the target. When the plugin's `sentry` MCP server is not authenticated, the user is asked to run `/mcp` and sign in.